**Tool names for comments on a Miro board**

Listing, replying and resolving are the three actions named in the tools that Claude has for comments on Miro boards. Their identifiers are `comment_list_comments`, `comment_reply` and `comment_resolve`. This trio is the comment group of the Miro connector, an integration found on the claude.com marketplace under the tagline "Access and create new content on Miro boards".